**Q: Anthropic's tool-using agent tutorial gets away with reading one tool request per response in Ring 2, then warns against that in Ring 3. What changed?**

Both the request settings and the number of tools changed. Ring 2 is the agentic loop with a single tool, `create_calendar_event`, and each of its Python requests to `claude-opus-5-6` includes this argument:

```python
tool_choice={"type": "auto", "disable_parallel_tool_use": True},
```

Its loop handles one `tool_use` block (Claude's request to run a tool) per response.

Ring 3 covers multiple tools and parallel calls. It adds `list_calendar_events` as a second tool and sends no `tool_choice` argument at all. A response there might carry several `tool_use` blocks, so the Ring 3 loop iterates over `response.content`, runs every one of them, and returns all the results in one user message.